Sunita looks after the build systems at a robotics startup. She is setting up the firmware team's area in the company's Claude organization and wants to see which automation accounts already belong to it before adding the one for a new test runner.

Starting from the workspace, the Claude API manages service accounts as workspace members at this path:

```
GET  /v1/organizations/workspaces/{workspace_id}/service_accounts
POST /v1/organizations/workspaces/{workspace_id}/service_accounts
```

List Service Account Workspace Members is the `GET`, and Create Service Account Workspace Member is the `POST` to the same path. This is separate from the workspace's `/members` path, so Sunita looks under `/service_accounts`.

Both calls require an OAuth access token with the `org:admin` scope, and Admin API keys are not accepted. She obtains the token with `ant auth login --scope org:admin`; a workload identity federation rule is the other way to get one.